**I can't find separate Compliance API activities for connect tokens and setup tokens on our Claude Enterprise MCP tunnel. Am I missing some? Also, how would I notice a tunnel getting archived?**

You aren't missing any, since one pair of activities covers both kinds of token. `tunnel_token_minted` marks the creation of a token, whether it's a connect token or a setup token, and `tunnel_token_revoked` marks a revocation of either kind. Archiving has its own activity, `tunnel_archived`.

Set alerts on all three. Token creation deserves attention because an Owner or Primary Owner can create both tokens, and an attacker holding both can add a certificate authority (CA) and impersonate your proxy. Cover the CA changes too, with `tunnel_certificate_added` and `tunnel_certificate_revoked`.